SEP-1024, titled "MCP Client Security Requirements for Local Server Installation," is a Standards Track proposal for the Model Context Protocol (MCP). Den Delimarsky is its author, it was created on 2025-07-22, and its status is Final. Having reached that status, SEP-1024 is kept as a historical record of the design as it was accepted. Protocol changes made after finalization do not appear in it, so the authoritative requirements are those in the current MCP specification and its changelog.